**Q: What does "stateful" mean for a Claude Managed Agents session, in practical terms? I mostly care about what happens to the transcript.**

It means the session is a resource that keeps its data. The transcript of a Claude Managed Agents session persists until you delete it, so removing it is an action you take. The same holds for sessions that use dynamic workflows, the beta feature in which an agent writes a program to run many agents and combine their results. This behavior is part of the data-handling terms for Managed Agents, together with the zero data retention (ZDR) status. Managed Agents is not eligible for ZDR, except for self-hosted Managed Agents under Legacy ZDR.